`params.max_tokens(64000)` applies an output limit of 64,000 tokens to request params in the Claude API Rust SDK. The result is bound back to `params` and then passed to the request. The chosen number affects which call fits: 64,000 is above 21,333, and with the default timeout the non-streaming `create()` fails before sending when `max_tokens` passes that threshold. A limit this large therefore goes with `create_stream()`.

```rust
let params = params.max_tokens(64000);
let mut stream = client.messages().create_stream(params).accumulate().await?;
```